# Decision guide: what Claude Code does with a prompt that starts with `/` but names no available command

Work through these questions in order to predict the result.

**1. Does the text look like a command?** If the first word is a path, for instance `/var/log/syslog`, or the first word after the `/` begins with punctuation, as the Lean doc comment opener `/--` does, Claude Code doesn't treat it as a command. Claude receives it as a normal message.

**2. Is this an interactive terminal session?** If so, an unmatched name runs nothing. You see a reply such as `Unknown command: /hepl. Did you mean /help?`, which offers the closest name or alias in the session's command menu and omits the suggestion when nothing is near.

**3. Is it another kind of session?** In these sessions, the prompt goes to Claude as a normal message, along with a note that the command didn't run:

- `-p` (non-interactive) runs
- Agent SDK applications
- The Code tab of the Desktop app
- The chat panel of the VS Code extension
- Cloud sessions and cloud scheduled tasks

**4. Is the name a built-in command that can't run in that session?** Claude Code then answers that the command isn't available, and the prompt isn't sent to Claude.

**5. Which version is running?** The list in question 3 applies from v2.1.274. Before that version, cloud sessions and cloud scheduled tasks were the only ones that forwarded an unmatched name to Claude. Before v2.1.273, those two replied `Unknown command` as well.